Hundreds of cumulative hours per week, saved on analytical and operational tasks with Claude, is the result that Anthropic reported for one financial institution's employees on October 30, 2025. The institution was Norges Bank Investment Management, abbreviated NBIM, and the claim was made in the Anthropic article "Building AI agents for financial services".